**The cost and payoff of a prompt evaluation pipeline**

A prompt evaluation pipeline, which scores a prompt to produce objective metrics, calls for more upfront investment in time and in testing infrastructure than trying a prompt once or a few times. For a Claude API application, that investment pays off in the reliability and robustness of the final product. The goal of the pipeline is to catch problems during development rather than after users encounter them.